Where does a lockfile or helper script go when an entry in Anthropic's Claude Code playground needs one? It belongs in the folder of the entry itself, alongside the entry's dependencies and instructions, so that the entry stays self-contained. The repository root is off limits for dependencies, package manifests and tooling. This layout rule is set by `CLAUDE.md` in the GitHub repository anthropics/claude-code-playground.